After Claude Opus 5.6 has reasoned through a math question and answered, a Python program can estimate the next request's input size without sending it. Rebuild the history in three parts: the original question, the assistant turn with its `thinking` block (reasoning text plus `signature`) and `text` block, and the new user message. Hand that list to the Anthropic Python SDK's `client.messages.count_tokens` with adaptive thinking set. The output has the form `{ "input_tokens": 88 }`.

```python
client = anthropic.Anthropic()

history = [
    {"role": "user", "content": "Are there an infinite number of prime numbers such that n mod 4 == 3?"},
    {
        "role": "assistant",
        "content": [
            {
                "type": "thinking",
                "thinking": "This is a nice number theory question. Let's think about it step by step...",
                "signature": "EuYBCkQYAiJAgCs1le6/Pol5Z4/JMomVOouGrWdhYNsH3ukzUECbB6iWrSQtsQuRHJID6lWV...",
            },
            {"type": "text", "text": "Yes, there are infinitely many prime numbers p such that p mod 4 = 3..."},
        ],
    },
    {"role": "user", "content": "Can you write a formal proof?"},
]

response = client.messages.count_tokens(
    model="claude-opus-5-6",
    thinking={"type": "adaptive"},
    messages=history,
)
print(response.json())
```